**I have to summarize a flag for my team lead. How is a finding laid out?**

*She'll ask what happened, how we know, and what we're doing about it. This is self-hosted Claude Managed Agents, and I haven't opened a risk detection finding before.*

Her three questions line up with the three parts you see after expanding the finding:

- **What Claude found** describes the act, so it answers "what happened?"
- **From the transcript** presents the evidence, which covers "how do we know?"
- **What to do** gives a recommended fix, your starting point for "what now?"

Findings are grouped by session, so locate the session in question and expand the finding there.